Whenever Anthropic launches a new Claude feature, employees at a logistics company ask their IT administrator, Tomasz, why they can't see it. He ends up reopening the same role and switching the new item on by hand.

The company is on a Claude Enterprise plan, and its custom role uses the Capability access option "Only selected." A role with that setting includes just the capabilities an admin has selected, so launches don't reach it. Tomasz can open the role in Organization settings > Roles, go to the Capabilities tab, choose "All capabilities" or "All generally available," and click "Save role." Roles on either option pick up new capabilities automatically as they launch. "All capabilities" also covers beta and research preview capabilities.

The feature must still be enabled for the organization, and the members' role must be set to "Custom" for the custom role to apply.